# When a Content capture selection reaches a Cowork session

Cowork monitoring, available on Team and Enterprise plans, exports events to an organization's OpenTelemetry collector. The **Content capture** checkboxes in **Organization settings > Data and privacy**, under **Monitoring**, choose which content, such as prompt text or tool inputs, travels with the metadata. Not every organization has these checkboxes yet. Where they exist, the effect of a save depends on the kind of session and on when it began.

**New work.** A Cowork session adopts whichever selection is saved at the moment it starts, and a new chat can follow that selection as well. A session on the user's computer reads the selection at startup. If that read fails, its events carry no content.

**Chats and cloud sessions already under way.** A save does not reach them while they remain in use. It lands only after they next stop running, and from that point they carry only what the saved selection still includes. Clearing a checkbox takes its content away, and selecting it again restores that content. A checkbox that was clear when the chat or session began is different: getting its content requires starting a new chat or session.

**Local sessions already under way.** These can hold on to the selection they started with.

**Scheduled tasks in the cloud.** Existing tasks pick up the save from the next run that starts its own session. When a user continues the session of an earlier run, the new events can include content selected after that run. If **Full model API traffic** is selected, they can also include that session's earlier prompts, responses, tool inputs, and tool results.